Electronic devices have a standardized way to connect to each other in the USB-C port. AI applications like Claude have a counterpart for linking up with external systems, such as databases or search engines. That counterpart, described as a USB-C port for AI applications, is the open-source standard called the Model Context Protocol (MCP).